`workflows.inline_agents` is the dynamic-workflows counterpart of `subagents.inline_agents` on the Claude Managed Agents (beta) type `multiagent_20261001`. Both concern agents that the coordinator defines itself. While workflows are on, disabling only the `subagents` one does not fully stop self-defined agents. Put the same value under `workflows` as well:

```json
"inline_agents": {"type": "disabled"}
```

Then list the workers that workflow runs should use in `workflows.predefined_agents`.